**Strong thinking for the design, a cheaper model for the typing**

A platform engineer likes using Claude Code's Opus model to work out a refactor, but running it through hours of routine edits drains her quota. She has been switching models by hand after each design discussion and sometimes forgets.

Claude Code has this pattern built in:

```text
/model opusplan
```

With `opusplan`, Opus is used while planning and Sonnet is used for execution. Writing the plan is the highest-value use of Opus, because that is where its deeper reasoning pays off. Once a good plan exists, carrying it out is mostly mechanical, and Sonnet handles it at a fraction of the cost; Opus costs several times more per turn. The conversation carries over when the model changes.

Exact model names, versions and availability change over time, so she should run `/model` to see what her account offers.